`voyage-law-2` is a Voyage AI by MongoDB text embedding model optimized for legal retrieval and RAG (retrieval-augmented generation). Its context length is 16,000 tokens, half that of `voyage-finance-2`, which is optimized for finance retrieval and RAG and accepts 32,000 tokens. Neither model offers a choice of vector size: both produce 1024-dimensional embeddings only. Both appear among the previous-generation models. With the `voyageai` Python package, the call uses `embed()`:

```python
import voyageai

vo = voyageai.Client()

texts = ["Sample text 1", "Sample text 2"]

result = vo.embed(texts, model="voyage-law-2", input_type="document")
```